**Partial Claude response has a dangling tool call and a `fallback` block. What goes back in the retry?**

*I'm continuing a refused response on another model with the credit token.*

Edit the refusal's `content` in three steps, and keep this order, as fallback credit (beta) requires:

1. Leave out every client `tool_use` block that has no `tool_result`. That covers your dangling call.
2. Leave out a `fallback` block from an earlier server-side fallback. If you prefer to keep it in place, send a `server-side-fallback` beta, because the block needs one.
3. Look at the block that is now last. If it's `text`, strip its trailing whitespace.

These steps apply when the token in `stop_details.fallback_credit_token` can continue the response.